`starting_at` and `ending_at` define the date range of a cost query in the Usage and Cost Analytics API. Cost for recent days can still change, and the final day in the range might be partial. To drop that day from a week-over-week comparison of Claude Enterprise members, move both values 1 day earlier. A June 9 to June 23 range becomes this in the Python SDK:

```python
client = anthropic.Anthropic()

cost_rows = client.beta.organization.analytics.cost.list(
    starting_at="2026-06-08T00:00:00Z",
    ending_at="2026-06-22T00:00:00Z",
    time_bucket_width="1d",
    actor_types=["user_actor"],
    group_by=["actor"],
    limit=1000,
)
```